# Pairing session: what the rubric does not supply

Tomás and Hana were planning an agent that drafts a quarterly summary for each account manager, using outcomes in Claude Managed Agents. An outcome pairs a description of the finished work with a required rubric, and a grader checks each attempt against it.

**Tomás:** The rubric is written. It says the summary must cite figures from last quarter's spreadsheets. Does the agent see those spreadsheets?

**Hana:** Not from the rubric. The rubric only describes how the result is scored. For input data, we upload the files and mount them in the sandbox. Then the agent can read and process them.

**Tomás:** It also has to act on behalf of each manager, and they all have their own credentials.

**Hana:** That is a job for vaults. Vaults are how Managed Agents authenticates per user, and we register a manager's credentials at the point where we create that manager's session.

**Tomás:** So files cover the data and vaults cover identity. Next question. We are on Claude Models on Google Cloud (Anthropic managed). Is there a different API for outcomes there?

**Hana:** No, it is the Managed Agents API. That holds on our platform, on Claude Platform on AWS and on the Claude API. In each place it is listed as beta, with all models supported.

**Tomás:** Then we can prototype with `claude-sonnet-5-5` and try `claude-opus-5-5` later.

**Hana:** Both are supported. The required beta header is `managed-agents-2026-04-01`.

Their task list ended with three items: mount the spreadsheets, register credentials through vaults at session creation, and send `user.define_outcome`.